**The two extra requests, as the gateway and the user see them**

The two extra requests that a Claude Desktop on 3P session (18.19841.1 or later) can send after an LLM gateway refusal both pass through the gateway. The second contains no `thinking` or `redacted_thinking` blocks in its `messages`. A refusal at a later message can produce two more requests. When the gateway refuses every request for one message, the user sees the error, and its text can end with `If other sessions work and this one keeps failing, start a new session.`